The Box Agent routes work across Claude models according to difficulty. As Anthropic's Box case study describes it, Sonnet typically interprets the user's request, searches Box for relevant source files and assembles the context. File generation often goes to the more capable Opus model. The case study names the two models as Sonnet and Opus without version numbers, and it qualifies the routing with the words "typically" and "often."